**Office updated on my Windows laptop, and now the Claude pane acts as if I'd never used it. My chats are gone and it's showing the welcome screens. Is this a known thing?**

Yes. After the September and October 2026 Microsoft 365 updates for Windows, Version 2608 and 2609, Office can open the Claude for M365 add-in on a new, empty storage folder. When that happens, earlier chat history and uploaded skills are no longer listed, the Instructions field in Settings is blank, and in Outlook the Writing style field is blank too. The add-in can also ask you to sign in or show its first-run screens again.

The earlier data isn't deleted, so don't clear the Office add-in cache. A later update can cause the same thing, and Anthropic is working with Microsoft on the behavior.